**Linking errors and billing errors**

Linked billing errors in Claude Platform OAuth (beta) divide by phase. While a customer is being linked, `auth.claude.com` returns them. While a customer is being billed, the Claude API does. An app sees a linking error either on its redirect URI or in the response to the code exchange. Whichever route it takes, no connection was made, a connection being the record that ties the customer's Claude organization to one of the app's user profiles.